**I assumed `message.content` from my `AnthropicFoundry` client in Python was a plain string. How do I get only Claude's words printed?**

`message.content` holds content blocks, the pieces that make up the reply, and each block has a `type`. With the Anthropic Python SDK on Foundry, loop over the blocks and print `block.text` for those whose type is `"text"`:

```python
from anthropic import AnthropicFoundry

client = AnthropicFoundry(api_key="...", resource="my-resource")

message = client.messages.create(
    model="claude-sonnet-5-6",
    max_tokens=1024,
    messages=[{"role": "user", "content": "Hello!"}],
)

for block in message.content:
    if block.type == "text":
        print(block.text)
```

The `if` line checks a block's type before the code reads `text` from it. That same loop also works on a message awaited from `AsyncAnthropicFoundry`.